**Q: I set `allowedOrganizationUuids` to an empty list, assuming that meant "no restriction," and the import option disappeared from Claude Desktop. Bug?**

That is the intended behavior. In Claude Desktop on 3P (third-party deployments), an empty or unreadable `claudeAiImport.allowedOrganizationUuids` list allows no organization, so no import is offered. To avoid the restriction, leave it unset; a null or empty string counts as unset.

When the string array is set, users import by sign-in only, and only from Claude.ai organizations with the listed IDs. It narrows `claudeAiImport.enabled` and turns nothing on by itself. It has no effect on `automatic3pImport`, the one-time background copy of earlier third-party sessions.

Each import is reported to your OpenTelemetry collector with its organization's ID. Set `otlpDesktopLogLevel` to `info` to receive that report.